**Q: I've always assumed sponsor staff can't be authors on the trial paper. Does the publication policy from Anthropic's clinical-trial-protocol skill bar them?**

It doesn't. Sponsor representatives may be co-authors if they meet the criteria of the International Committee of Medical Journal Editors (ICMJE). Investigators and key contributors are eligible for authorship as well.

The skill, from the anthropics/healthcare repository, lists four ICMJE criteria:

1. Substantial contributions to conception/design, or to data acquisition, analysis or interpretation.
2. Drafting the manuscript or revising it critically for intellectual content.
3. Final approval of the version to be published.
4. Agreement to be accountable for all aspects.

Authorship disputes are resolved by the steering committee or the principal investigator (PI).